A contractor named Tobias is writing a script that pulls tokens from his client's secret store, one that isn't AWS Secrets Manager or Google Cloud Secret Manager, and drops them into files for the self-hosted Agent Proxy used with Claude Code. His first draft logs in with his own admin login, since it already sees every secret.

That draft doesn't meet the requirements for this root script. The script has to sign in as the VM's own identity, and that identity may read the secrets the proxy needs and no others. The reason is that any process on the VM can use the machine's identity, not just the script. Tobias should therefore give the VM's identity read access to those specific secrets and grant it nothing else, then list each copied file with `file:` in the proxy's secrets file.